**Letting a user check a fraud dashboard by eye**

To let a user inspect results visually, the fraud-detection skill in Anthropic's anthropics/healthcare repository has Claude open the run's `index.html` dashboard. Claude Code Desktop with the preview tool uses `npx serve "$FRAUD_OUT_DIR"`, where the variable names the run directory. A terminal with no preview tool gets this chain of openers:

```bash
f="$FRAUD_OUT_DIR/index.html"
open "$f" 2>/dev/null \            # macOS
 || xdg-open "$f" 2>/dev/null \   # Linux
 || wslview "$f" 2>/dev/null \    # WSL
 || powershell.exe start "$(wslpath -w "$f")" 2>/dev/null \  # WSL→Windows fallback
 || cmd.exe /c start "" "$f" 2>/dev/null \                   # Windows
 || echo "Could not auto-open; open manually: $f"
```

In eval, CI, Cowork or any other headless or non-interactive run, only the path is reported. If serving or opening fails, the run still counts as complete.